When a presenter leaves and a new one joins, an HR systems administrator wants the roster of people hosting the company's online programming to change by script, and he also wants a list of the related videos. The Hubs tag of the Zoom Events API offers five operations for this, listed in the partner-built Zoom plugin in Anthropic's knowledge-work-plugins repository:

```
GET    /zoom_events/hubs                             getHubList
GET    /zoom_events/hubs/{hubId}/hosts               gethubhostList
POST   /zoom_events/hubs/{hubId}/hosts               createHubHost
DELETE /zoom_events/hubs/{hubId}/hosts/{hostUserId}  deleteHubHost
GET    /zoom_events/hubs/{hubId}/videos              ListHubVideos
```

He lists hubs with `getHubList` and sees a hub's current hosts with `gethubhostList`. A POST to the same `hosts` path creates a new hub host. Removing the departing presenter takes a DELETE request that includes the `{hostUserId}`. A hub's videos are listed with `ListHubVideos`.